A real-estate search agent keeps sending requests long after Claude has given its answer. The developer's loop appends a follow-up message on every pass, including passes with no tool call.

The agent is built on the tool runner, the beta helper in the Claude SDKs that loops over Messages API requests and runs tools. When message history is unmodified and Claude's message has no tool calls, the loop exits. When history was modified, the runner uses the modified state. State should therefore change only under a condition, so that a turn without tool calls can still end the loop. A cap on iterations adds a bound: `max_iterations` in Python and TypeScript, `maxIterations` in C# and PHP, `.maxIterations()` in Java, and `MaxIterations` in Go. In Python, passing `max_iterations=10` to `client.beta.messages.tool_runner(...)` sets that limit to 10.